**Q: My chatbot has no tools. I can still just pass `compaction_control` and be done, right?**

Not for a plain chat app. According to the Claude Cookbook published November 24, 2025, the `compaction_control` parameter of the Anthropic Python SDK works with `tool_runner`, which serves agentic workflows that use tools. A simple chat application without tools has to implement compaction manually, following the same principles: watch token usage, ask Claude for a summary when a threshold is exceeded, replace the message history with that summary, and carry on. That guidance concerns SDK-based compaction. If the chatbot runs on Opus 4.6, the recommendation is server-side compaction, which handles context management automatically without any SDK-level configuration.